MCP tool search is a feature of Claude Desktop on 3P (third-party deployments) that loads the schemas of MCP (Model Context Protocol) tools on demand. Without it, a session inlines every MCP tool schema into the context window. The feature changes what leaves the app: while tool search is on, sessions send experimental request headers and fields to the LLM gateway or provider, and that gateway or provider has to accept them. Tool search is off by default on some deployments.